A podcast producer plans her editing work around the day her weekly Claude allowance renews. She has a free offer to refill her usage midweek but hesitates, fearing that it will restart the seven-day clock and push her renewal to a different day.

Her calendar is safe. The offer is a limit reset, which Claude gives occasionally to eligible plans to restore usage according to the type shown. Using one has no effect on the weekly schedule, and her weekly limits will still reset on their usual day and time. If she uses a weekly reset in the middle of the week, the weekly limit goes back to full right away, and the regular renewal arrives when it always does. She finds it under Limit resets in Settings > Usage. Using it can't be undone.